**I expected a long back-and-forth with sales to get a BAA for the Claude API. Is there a self-serve route?**

For eligible organizations, there is. They can review and execute the Business Associate Agreement (BAA) and enable HIPAA readiness directly from the Claude Console. HIPAA readiness is the Claude API arrangement for organizations that handle protected health information (PHI), and it requires both the signed BAA and a HIPAA-enabled organization.

Keep the setup step separate from actual usage. Enabling HIPAA readiness from Console settings is supported, but processing PHI through the Claude Console interface is not covered. PHI belongs in calls to the Claude API (`api.anthropic.com`) that use features listed as eligible in Anthropic's feature eligibility table.